**When a merge deletes imported instructions**

Imported project instructions can be lost in one case in Claude Desktop on third-party (3P): you merge a same-name imported project into an existing project that has its own instructions, on an older app version. The merge then discards the imported set. Newer versions keep the imported instructions in that case and present them in the existing project for you to review and accept. The dividing line is Claude Desktop 20.10192.0, the first version with the newer behavior.